**`bundle_id` in List Bundle Targets**

`bundle_id` is the path parameter of the Claude API's beta List Bundle Targets endpoint for Claude Tag. It is a string that holds the Bundle's identifier, and such identifiers start with `capp_`. The value selects the Bundle whose attached Slack channels and Slack workspaces are listed, and it fills the placeholder in this path:

```
GET /v1/organizations/claude_tag/bundles/{bundle_id}/targets
```